# Reference card: when an MCP value won't convert

The Anthropic SDKs ship client-side helpers that translate Model Context Protocol (MCP) types into Claude API types for developers who run their own MCP client. A helper fails when it meets an MCP value that the Claude API does not support.

**Error by language**

| SDK language | Error | Delivery |
| --- | --- | --- |
| Go | `UnsupportedValueError` | Returned as an error |
| Java | `AnthropicInvalidDataException` | Thrown |
| C# | `AnthropicInvalidDataException` | Thrown |
| Python and the other SDKs with helpers | `UnsupportedMCPValueError` | Thrown |

**Possible causes**

- A content type the Claude API does not support.
- A MIME type the Claude API does not support.
- A resource link. Have your MCP client resolve the link first, and convert only afterward.

**Where resources get converted in Python**

Both resource helpers come from `anthropic.lib.tools.mcp`. Below, `client` is an `AsyncAnthropic()` instance and `mcp_client` is an initialized MCP `ClientSession`. The marked lines are the points where the error would be raised.

```python
from anthropic.lib.tools.mcp import mcp_resource_to_content, mcp_resource_to_file

resource = await mcp_client.read_resource(uri="file:///path/to/doc.txt")
block = mcp_resource_to_content(resource)  # conversion
response = await client.beta.messages.create(
    model="claude-opus-5-6",
    max_tokens=1024,
    messages=[{
        "role": "user",
        "content": [block, {"type": "text", "text": "Summarize this document"}],
    }],
)

file_resource = await mcp_client.read_resource(uri="file:///path/to/data.json")
file_object = mcp_resource_to_file(file_resource)  # conversion
uploaded = await client.files.upload(file=file_object)
print(uploaded.id)
```

`mcp_resource_to_content` yields a content block that sits in a user message's `content` array next to other blocks. `mcp_resource_to_file` yields a file object for `client.files.upload`, and the upload's identifier is read from `uploaded.id`.